**Deciding whether to upgrade the SDK when your code calls the Files beta namespace**

Many integrations with the Claude Files API were written against the SDK's beta namespace, such as `client.beta.files` in Python, while the API required the `files-api-2025-04-14` beta. That namespace changed in specific releases, so check which case describes your code before you upgrade.

The changing releases are Python 1.2.0, TypeScript 0.122.0, Ruby 1.67.0, PHP 0.45.0, Go 1.68.0, C# 12.44.0 and Java 2.59.0. Rust has had the new behavior since 0.1.0, its first release. In these releases and later ones, beta namespace calls omit `files-api-2025-04-14` and return the stable shapes under `Beta`-prefixed type names.

**Your code depends on the old beta types.** Before the change, the beta namespace's types matched the responses of `files-api-2025-04-14`. A Python service that needs those types should stay on a release earlier than 1.2.0 until the migration is done. The same reasoning applies to the other SDKs at their own version boundaries.

**Your code only uploads, lists, downloads and deletes files.** Move to the stable namespace. It is `client.files` in Python, TypeScript and Ruby, `client.Files` in C# and Go, `client.files()` in Java and Rust, and `$client->files` in PHP.

**Your code needs a Files feature that is in beta.** Keep the beta namespace for those calls and pass the feature's beta. One example is `scope_id`, which under a Managed Agents beta header narrows a file list to the files of a single session. The beta namespace is `client.beta.files` in Python, TypeScript and Ruby, `client.Beta.Files` in C# and Go, `client.beta().files()` in Java and Rust, and `$client->beta->files` in PHP.